To save money, the author of a stamp-appraisal service configures reasoning one way for the request in which Claude picks a catalog lookup, and another way for the request that returns the lookup's result. Nothing errors, but cache hits on the conversation disappear.

On the Claude API, the tool call and its result belong to one assistant turn, and a turn runs with a single `thinking` setting. When the setting changes between a call and its result, three things follow without any error:

1. The API serves that request with thinking off.
2. It can strip thinking blocks that would leave the turn invalid.
3. Cached messages miss.

The service should hold `thinking` fixed until Claude gives its full response, then change it for the next turn. Checking a response for `thinking` blocks confirms whether Claude actually thought.